A schema copied from another system can make Claude Sonnet 5.6 or Claude Opus 5.6 return a 400, whether it defines structured outputs or a strict tool. The cause to look for is a keyword that JSON Schema doesn't include, and `nullable` is one example. If the schema is clean, check whether the request asks for Fast Mode. Unless the Fast Mode page lists it for the platform, both models reject `speed: "fast"` with a 400.